Two requests from Daniel's support bot look the same to him, yet the second one apparently did not reuse the prompt cache. He has been saving both request bodies to files and comparing them line by line to find what changed.

The beta Claude Messages API can explain the difference itself. `POST /v1/messages` takes an optional `diagnostics` body parameter for request-level diagnostics. Daniel supplies `previous_message_id`, identifying the earlier message he wants to compare against, and the response then includes `diagnostics.cache_miss_reason`. That field explains any prompt-cache divergence from the prior request.

```json
{
  "diagnostics": {"previous_message_id": "ID_OF_THE_EARLIER_MESSAGE"}
}
```

He adds this next to his usual `model`, `max_tokens` and `messages`, replaces the placeholder with the real ID, and reads `diagnostics.cache_miss_reason` in the response.